**Amazon Bedrock is not Claude Platform on AWS**

Amazon Bedrock and Claude Platform on AWS both offer Claude Managed Agents in beta, but different companies operate the service. On Amazon Bedrock, the operator is AWS. The agent's built-in tools run in your own AWS account or on your own machine, and you set that up by following AWS's documentation. On Claude Platform on AWS, the operator of the service is Anthropic.